A developer who maintains a recipe-planning app written in Python has postponed a major version bump of the Claude client library for months. Past major upgrades of other libraries forced her to rewrite whole modules, and she has blocked out two weeks in case this one does the same.

The upgrade of the `anthropic` Python SDK from 0.x to 1.x is deliberately a small step from the last 0.x release. No method was restructured, and 1.x requires no new coding pattern, so she can keep the overall design of her Claude API calls.

Her planning should focus on three kinds of change: long-deprecated surface was removed, the HTTP layer moved from `httpx` to `httpx2`, and the minimum Python version became 3.10. Almost every required edit is mechanical.